An event ticketing site answers seating questions by showing Claude the same venue map with every visitor's query. The code re-encodes that map and ships the identical data each time.

The Files API suits this case. It is the image source meant for pictures used repeatedly, or for avoiding encoding overhead. The site uploads the map a single time and receives a `file_id`, an identifier for the uploaded file. Later Messages API requests point to that ID and no longer resend base64 data. In Python, where `file_upload` is the result of `client.files.upload`, the content block is:

```python
{
    "type": "image",
    "source": {"type": "file", "file_id": file_upload.id},
}
```

The site keeps the ID and reuses it for each seating question. On Amazon Bedrock and Claude Models on Google Cloud (Google managed), this option is absent, since only base64 sources are available there.